`SDKPermissionDeniedMessage` (`type: "system"`, `subtype: "permission_denied"`) is a stream event in the TypeScript Agent SDK, emitted when the permission system denies a tool call without an interactive prompt. A UI can use it to render the denial as it happens, rather than only observing the `is_error` tool result that follows. The event is best-effort: occasionally Claude Code records a denial and emits nothing. The authoritative record is `permission_denials` on the result message.

```typescript
if (message.type === "system" && message.subtype === "permission_denied") {
  console.log(message.tool_name, message.message);
}
```